**Q: I've got slides to build. I heard you can tell /create-viz it's for a presentation and also get several charts from one request. True?**

A: Both are true. The tips in the create-viz skill of Anthropic's Data Analyst plugin say to specify "presentation" if you need larger fonts and higher contrast. They also say you can request multiple charts at once, with the sample wording "create a 2x2 grid of charts showing..." followed by whatever you want plotted. When a request produces panels that are meant to be compared, the skill's accuracy rules call for consistent scales across them.